**Checking each MCP tunnel after archiving**

The check of each tunnel is required after archiving a compromised Claude Enterprise MCP tunnel, and before continuing, in either of two cases:

- An Owner's account could also be compromised. Secure that account first.
- A cluster or host could be exposed, and the tunnel's page showed "Use connect tokens for this tunnel" or a **Beta token**.

If a tunnel you have to check runs a release before 3.0.0, ask your Anthropic account team for the check, and revoke no certificate until then.